"Who turns off the credentials the installer used?" a team lead at an auction house asks, after a one-shot container finished provisioning the link between Claude and the lot-catalogue MCP server.

Nobody has to. In the programmatic Docker Compose install of MCP tunnels on Claude Platform (research preview), the setup component authenticates through Workload Identity Federation. It uses that to fetch the tunnel token, generate a CA and server certificate, and register the CA with Anthropic:

```bash
docker compose run --rm setup
```

Workload Identity Federation tokens are short-lived. Their default lifetime is 1 hour and they expire automatically, so there is nothing to revoke after setup completes. The team lead can leave that step off the handover list. This applies to the federation tokens; the tunnel token in `data/tunnel-token` is a separate value that `cloudflared` goes on using as `TUNNEL_TOKEN`.